Claude Managed Agents, which is in beta, is the option through which Anthropic hosts a firm's agents. Anthropic's guide "The AI investment firm" presents it as one of two ways to run agents that a firm's developers build with the Claude Agent SDK (software development kit). The other way is for the firm to run those agents in its own environment.